An agent in Claude Managed Agents has three tools, and a session is created with an override that lists a fourth tool alone. That session ends up with one tool, because a supplied value replaces the agent's value in full. To run with all four, the request lists the three originals next to the new one. This no-merge rule governs every value in `agent_with_overrides`, the form of the `agent` parameter that changes the configuration for a single session.